**Order of rollout: fix history edits, then enforce**

An application that still truncates turns or re-renders its system prompt has conversations whose thinking blocks no longer match their history, on Claude models with preserved thinking such as Claude Haiku 5.5. Turning on enforcement for live traffic exposes all of those breaks immediately, as dropped reasoning or as failed requests. The safe sequence is to ship the fixes for those edits first. The switch in question is the Claude API request field set to `drop_block` or `error`: copied into production code, it enforces the check on every request that includes it.